**When a Claude Tag channel is missing a tool**

Suppose a Slack channel's work calls for a database client or a language runtime that Claude doesn't have, or depends on particular environment variables, or needs wider access to the web. These gaps come from how Claude Tag runs channel sessions: each one starts in a sandbox holding a standard toolset. The way to close such a gap is to give that channel an environment.